`pyvar-arch-storage` is the single skill included in the Pyvar Arch Storage plugin in the Claude marketplace. Its description presents it as architecture notes written for contributors to the pyvar codebase, which is hosted at github.com/fibtecltd/pyvar. The notes concern one part of that codebase: how pyvar stores its results.